# Questions from a finance review of Claude Managed Agents

**What does Anthropic charge for when we run Claude Managed Agents?**
There are two billed dimensions. One is tokens, and the other is session runtime. A forecast needs a line for each.

**One team uses Amazon Bedrock. Can we forecast its sessions from Anthropic's published Managed Agents rates?**
No. On Amazon Bedrock the usage is billed by AWS, and Anthropic's listed rates for Claude Managed Agents are not the ones in effect there.

**Another team uses Claude Platform on AWS. Is that the same arrangement as Bedrock?**
It is a different one. On Claude Platform on AWS, the charges for session tokens and session runtime convert at the standard rate to Claude Consumption Units, and usage is billed in those units.

**Do Claude Consumption Units appear on any other platform?**
Yes. Claude Models on Google Cloud (Anthropic managed) bills usage in the same units.

**We are considering self-hosted Claude Managed Agents. Where is the price?**
Contact your Anthropic account team, which handles pricing for the self-hosted option.

**Our agents search the web during sessions. Is that an extra item?**
A web search triggered inside a session incurs the standard charge of $10 USD per 1,000 searches under Anthropic's listed rates, which exclude Amazon Bedrock. That is the same rate that the web search tool carries on the Claude API, where the search results also count as input tokens, both as Claude continues searching within a turn and in the conversation turns that follow.